# How auto mode treats PreToolUse hook output in Claude Code

A `PreToolUse` hook runs before each tool call and can return a `permissionDecision`, rewritten parameters in `updatedInput`, or both. Auto mode adds a classifier that reviews calls, and the two mechanisms interact differently depending on what the hook returns.

An `"ask"` decision normally routes the call to the permission prompt, leaving the classifier out of the decision. One exception covers calls that Claude Code's own checks flag as well, including writes to protected paths and commands that ask to run outside the sandbox. For those, the classifier may deny the call before the user sees any prompt. When it approves, the prompt normally still follows.

A second exception is `SubagentHandback`, the tool through which a subagent delivers its report. An `"ask"` produces no prompt for it, and the call runs even over the classifier's objection. Only `"deny"` stops it. Claude Code then tells the subagent that the report wasn't delivered and that it should call the tool again, up to three times. Against a hook that keeps denying, the subagent ends with no report delivered through this tool, and the waiting conversation receives a note saying so.

Rewriting without deciding is a separate case. When a hook supplies `updatedInput` and omits `permissionDecision`, Claude Code can deny the call if server-side classifier review hasn't covered the new input. Interactive terminal and VS Code sessions on a direct Anthropic API connection report this as "a hook changed this call's input after auto mode reviewed it". Should Claude repeat the changed input exactly in its next response, the hook runs once more and may deny the call or send it to the prompt, but its `updatedInput` is discarded so that the server-reviewed input is what executes.